Mend AppSec MCP, according to its Claude marketplace listing, serves users ranging from the individual developer fixing an issue to the security leader managing an application security (AppSec) program. The listing says it puts the right Mend context into the workflow where decisions are being made. It names four aims: helping teams prevent new risk, resolve existing findings faster, prioritize what matters, and demonstrate measurable security progress.